**Q: Our customers will use the agent inside our product. launch-your-agent builds that customer-facing app too, doesn't it?**

No. In the productized option of Anthropic's launch-your-agent skill for Claude Code, your own app owns the user experience, and building it is your job. That app calls the Claude Managed Agents API and handles creating sessions and vaults (which hold credentials) per user, streaming events, rendering outputs and surfacing tool confirmations. The skill builds the worker agent behind it. What you get toward the app is the build sheet, the structured record of every primitive decision from the interview, which gives you the API map for the work.